**Chat and Cowork unified**

**Chat and Cowork unified** is what determines whether a Team or Enterprise organization has the new Claude experience, which combines chat and Claude Cowork. Where it is turned on, the new experience is available. Where an organization hasn't turned it on, chat and Cowork remain separate options. The same combined experience is rolling out to Pro, Max, and Ultra plans.